**The Zoom plugin's "Interview Answer: Routing with zoom-general" file is short. Where's the authoritative version?**

Look at the Query Routing Playbook, in the file `query-routing-playbook.md`. The "Interview Answer: Routing with zoom-general" reference, part of the partner-built Zoom plugin for Claude in the anthropics/knowledge-work-plugins GitHub repository, gives a four-step short answer: classify the query in the `zoom-general` triage skill, route to the minimum specialized skills, execute them in sequence, and ask one disambiguation question if the query is ambiguous. It then links to the playbook under the label "Canonical guidance and handoff structure". The link appears in the file as:

```markdown
[Query Routing Playbook](query-routing-playbook.md)
```